**Silencing one plugin server without uninstalling the plugin**

Someone who wants to keep a Claude Code plugin but stop connecting to a Model Context Protocol (MCP) server that it bundles can switch that server off and leave the plugin in place. Actual removal is a different action: plugin servers are added by installing the plugin and removed by uninstalling it. The off switch for an installed plugin server is in `/mcp`, where such servers are shown with indicators that identify their plugin origin.